**Q: Our designer made mockups in Figma, and we need the app to talk to Stripe and to an API we run ourselves. Can Claude help with any of that on Bubble?**

All three are covered. With the Bubble MCP, the beta connection that lets Claude build in your Bubble account, you can ask Claude to connect your app to other services, and Bubble's listing in the Claude marketplace gives Stripe and your own API as its examples. On the design side, you can ask Claude to match a design from a Figma file. A screenshot works as the design reference as well, if that is what you have.